**I'd like the Sentry autofix agent to browse docs and update issues. How careful do I need to be when switching those on?**

Very careful. In this Claude Managed Agents quickstart, the agent's shell runs under `always_allow`, and it reads text that an attacker can write. The design rules in its `CLAUDE.md` say that anything that could widen what the agent reaches "needs the same scrutiny as handing a stranger that capability."

The rules name four examples: a new `allowed_hosts` entry, an enabled web tool, `update_issue`, and `execute_sentry_tool`. Both of your ideas are on that list. Before enabling a web tool or `update_issue`, ask whether you would give that ability to someone you don't know.